**Q: So I've got Zoom Virtual Agent loading nicely in my Android WebView, callbacks work, and routing works too. I'm wondering what I'm supposed to do when it's time to leave that screen. Is there a teardown step I should add?**

A: There is one, and it has two parts. The Zoom plugin for Claude, in the partner-built folder of Anthropic's knowledge-work-plugins repository, includes a virtual-agent skill whose Android WebView lifecycle ends with "Close view and clean references on exit." On exit, the app should therefore close the view and also clean its references. This is the seventh and last step, directly after the step in which the app routes URL actions and handoff payloads.